**Values of `role` in `BetaExternalStorageFailedCheck` (Claude API, beta)**

The `role` field of `BetaExternalStorageFailedCheck` identifies the part of an access grant that a failed check is about when the Claude API verifies External Storage, a bucket registered from the organization's own cloud account. It can be `null` or one of seven names:

```
"ingest"
"maintenance"
"media_erasure"
"read"
"transcripts"
"transcripts_verify"
"verify"
```

New names may be added to this list.